The `env` block of server-managed settings configures OpenTelemetry export only in sessions that receive those settings, and that set has limits. An organization that turns on Claude Code telemetry through this block and expects every surface to follow will find Cowork unaffected. Server-managed settings never reach Cowork sessions, which is why Cowork telemetry needs a configuration of its own.